Before leaving her build-and-review script running overnight, a solo founder asks herself when it ought to quit, and how she could end it sooner if she changes her mind.

The README of anthropics/cwc-long-running-agents names three exit conditions for such a wrapper loop. The loop should exit when the contract file has nothing left failing, when a cycle makes no changes, or when a budget is hit. The contract file is `test-results.json`, in which every feature starts as `"passes": false`. The README's example loop tests only that first condition, so the other two checks are hers to add.

To stop early, she creates an empty file:

```bash
touch AGENT_STOP
```

The repository's `hooks/kill-switch.sh` hook halts every tool call while an `AGENT_STOP` file exists at the project root.